No helper agents have to be created ahead of time for a dynamic workflow run in Claude Managed Agents (beta). If an agent starts a run to check many sources and has been given no existing agents to draw on, the workflow defines all the agents in that run. Threads aren't the client's job either, since the server creates session threads for the run when its workflow calls for them. The optional list that would supply existing agents is `workflows.predefined_agents`.